While describing his team's rules, a commercial lawyer types a threshold from memory that differs from the figure in a document he pasted earlier. The cold-start-interview skill of the commercial-legal plugin (anthropics/claude-for-legal) is meant to catch this. When a user gives a rule citation, statute number, case name, deadline, threshold, jurisdiction or registration number that Claude can sanity-check, Claude checks it before writing it into the configuration. If the answer conflicts with Claude's understanding or with pasted material, Claude raises it:

> "You said the threshold is X; my understanding is Y — can you confirm which goes in the profile? `[premise flagged — verify]`"

The reason is that the configuration file, CLAUDE.md, feeds everything the plugin produces, so a wrong fact written there propagates into every future output. The skill calls this check one of the highest-leverage moments in the product.